Reviewing AI-generated classroom material means testing it on four fronts. The teacher checks subject-area accuracy first. Level comes next, including whether key vocabulary or concepts are introduced and supported for the learners. The third test is whether the material supports the students' task and the direction the lesson must take, and the last is whether any part would land badly with these particular students. In Claude Academy's "AI Fluency for K-12 Educators" course, these four tests form Ms. Okafor's Discernment checklist, where Discernment means judging what the AI returned.